**One header per agent operation, or one for all?**

*I'm about to script updates, version listing and archiving for my Claude Managed Agents agents. Should I hunt down a different beta header for each call?*

No hunting needed. Agent configurations, the reusable and versioned definitions of an agent, have exactly one required beta header: `managed-agents-2026-04-01`. The feature is in beta, and requests that work with agent configurations need that value whichever operation they perform. These Python SDK calls, for example, both belong to the feature:

```python
for version in client.beta.agents.versions.list(agent.id):
    print(f"Version {version.version}: {version.updated_at.isoformat()}")

archived = client.beta.agents.archive(agent.id)
```

Run the archive call with care: archiving makes the agent read-only and cannot be undone.